A schema property called `a` with type `integer` ends up in a Go field only if your code puts it there. In a hand-written Claude tool loop, declare an `int` field `A` tagged `json:"a"`, and do the same for each other property. Reading `block.Input` will not supply the numbers, as that field is an unparsed `json.RawMessage`. Take the raw JSON from the tool-call variant with `variant.JSON.Input.Raw()` and feed it to `json.Unmarshal`.

```go
case anthropic.ToolUseBlock:
    var in struct {
        A int `json:"a"`
        B int `json:"b"`
    }
    if err := json.Unmarshal([]byte(variant.JSON.Input.Raw()), &in); err != nil {
        log.Fatal(err)
    }
    result := fmt.Sprintf("%d", in.A+in.B)
```